`https://api.anthropic.com` is the audience that a workload asks for when it obtains an identity token (a JWT-SVID) from Idira Secure Workload Access to exchange for an Anthropic access token. If a decoded token lacks that value, request a new one with it. In the same check for Workload Identity Federation, confirm that the token names the issuer URL you registered. The audience is read from the `aud` claim and the issuer URL from `iss`.